`/usage` in Claude Code's fullscreen mode reordered its display for subscribers in version 2.1.326, released November 16, 2026. Plan limit bars were placed first, ahead of session cost. The change applied to subscribers in fullscreen mode, and it did not alter the opening of `/cost`, which still started with cost.